A data engineer's parser crashes the moment it tries to loop over the reply that lists his organization's storage buckets. He had assumed the body was a bare JSON array and iterated over it directly.

The beta List External Storage endpoint of the Claude API, `GET /v1/organizations/external_storage`, returns an object with two fields. The first, `data`, is an array of `BetaExternalStorage` objects, one for each External Storage on the current page. The second, `next_page`, is either a string or null: a string is the opaque cursor to pass as `?page=` for the next page, and null means there are no more results.

The fix is to iterate over `data` and to declare `next_page` as nullable in his types, so that the last page parses as cleanly as the others.